**`cycle` and `cycles` in the Linear GraphQL API**

`cycles(filter, first)` lists Linear cycles and `cycle(id)` fetches one. The linear-api skill reference in Anthropic's claude-tag-plugins repository gives the key fields of a cycle in the selection below, including `progress`, three history fields and `uncompletedIssuesUponClose`. Cycles are usually auto-created, though `cycleCreate(input: {teamId, startsAt, endsAt, name})` makes one directly. `cycleUpdate(id, input)` renames a cycle or edits its dates.

```graphql
cycle { id number name startsAt endsAt completedAt progress scopeHistory completedScopeHistory issueCountHistory issues uncompletedIssuesUponClose }
```